Firmware for a line of smart thermostats spans thousands of files across a dozen hardware variants. An agent on the Claude API locates every use of a temperature constant before a release, and the engineer watches its searches crawl past one at a time. None of them changes anything, so waiting in line seems pointless.

The searches queue because they run through bash. There the harness, the code that handles Claude's tool calls, can't tell a safe search from an unsafe command and must serialize them all. The remedy is to expose the searches as dedicated tools, such as `glob` for finding files and `grep` for searching their contents. Read-only tools like these can be marked parallel-safe, so the harness can run several at once. Commands that modify the repository can remain in bash.